# Incident review: a Rust batch job that never reached the Claude API

This review describes an example failure in a nightly job built on the Claude API Rust SDK. The job asks Claude for a long product manual and writes the result to a file.

**Trigger.** An engineer raised the output limit with `let params = params.max_tokens(64000);` and left the non-streaming `create()` call in place. The client used the default timeout.

**Symptom.** The job returned an error on every run, and no request left the machine.

**Cause.** Under the default timeout, the Rust SDK's `create()` fails before sending whenever `max_tokens` is above 21,333. A limit of 64,000 is well past that line, and such requests have to be streamed.

**Fix.** The job switched to `create_stream(params)`. Nobody watches its output as it arrives, so the team wrote no event loop. Reading events with `try_next()` is optional when only the finished message is wanted: `accumulate()` makes the stream build that message, and `final_message()` returns it.

```rust
let params = params.max_tokens(64000);
let mut stream = client.messages().create_stream(params).accumulate().await?;
let message = stream.final_message().await?;
```

The code that writes the file still receives one complete message, even though the request is now streamed.

**Follow-up.** Streaming brought one new fact into the job's error handling. The SDK doesn't retry a stream once it has started, and an API error partway through is reported as `anthropic::StreamError::Event`. The team decided that the job's own code would determine whether to send the request again after such an error.